**Q: My everyday `ant` login is the one I use for everything. Should I just add admin rights to it so I can manage service accounts through Anthropic's Admin API?**

Keep admin access in a separate profile. A dedicated `ant` CLI profile stops your routine commands from running with elevated access. Before logging in, check which profile is active, because you will want to reactivate it when you finish:

```bash
ant profile list   # the active profile is marked *
ant auth login --profile admin --scope "org:admin" --base-url https://api.anthropic.com
```

That login gives the `admin` profile an OAuth token with the `org:admin` scope. The Admin API (`/v1/organizations/*`, which manages the organization itself) requires this kind of token for service accounts, since those endpoints reject API keys. Interactive login is for a person at a terminal. Automated workloads such as CI use a federation rule instead.